After a week of running, Dmitri's tutoring platform has many leftover open connections to Zoom from lessons that ended days ago. He needs to know how his server can tell that a lesson's feed is over.

The final stage of the RTMS lifecycle, as described by the Zoom plugin for Claude in the `anthropics/knowledge-work-plugins` repository, answers this. RTMS is Zoom's flow for streaming live media to a server over WebSockets. A stream ends with a `.rtms_stopped` event for the meeting, webinar or session, the counterpart of the `.rtms_started` event that began it. When the stop event arrives, the app closes its sockets and cleans up. An RTMS client holds two connections, the signaling WebSocket and the media WebSocket, so Dmitri's server should close both once the stop event for that lesson comes in.